**Q: Two of our Claude API keys show different `scope` shapes in the Admin API response, and one has no workspace ID at all. Is that record broken?**

Nothing is wrong with it. In the Claude Admin API, `scope` says where a key can work, and only one of its two forms carries a workspace ID.

A key limited to a single workspace looks like this:

```json
{"type": "workspace", "workspace_id": "wrkspc_..."}
```

A key scoped to the organization looks like this:

```json
{"type": "organization"}
```

The second kind can work in several workspaces, which is the key you're looking at. Read `type` first in your parser, and expect `workspace_id` only when the type is `workspace`. Keep `scope` apart from `principal`, a separate field that gives the identity the key acts as.